**`404 Not Found` and `400 Bad Request` on MCP Streamable HTTP**

`404 Not Found` and `400 Bad Request` are the HTTP status codes that the 2026-07-28 revision of the Model Context Protocol (MCP) specification defined for protocol errors on the Streamable HTTP transport (SEP-2575). Servers MUST return `404 Not Found` for a method they do not implement. They MUST return `400 Bad Request` when a request lacks a required `_meta` field or needs a client capability that was not declared.